**How an MCP client advertises optional extensions**

To show support for an optional Model Context Protocol (MCP) extension under schema version 2026-07-28, a client pairs the extension's identifier with a per-extension settings object, using `{}` when it supports the extension without settings. The identifier MUST carry a prefix and MUST obey the naming rules for `_meta` keys. These pairs go in the `extensions` field of `ClientCapabilities`:

```json
{
  "extensions": {
    "io.modelcontextprotocol/oauth-client-credentials": {}
  }
}
```